**Which tool events can pause a Claude Managed Agents session?**

*I'm writing the event handler and want to know what can block the agent, and how I spot a call that needs approval.*

Two situations can pause a session in Claude Managed Agents (beta): the agent calls a custom tool, or a tool call needs your confirmation under a permission policy. The call shows up as one of three events: `agent.custom_tool_use`, `agent.tool_use` or `agent.mcp_tool_use`.

Look at the call's `evaluated_permission` value. Java and PHP spell it `evaluatedPermission`, and C# and Go spell it `EvaluatedPermission`. When it's `ask`, reply with a `user.tool_confirmation` event. For a custom tool, approval is only the first step: once the call is allowed, you also run the tool and send `user.custom_tool_result`.